**Q: My code walks a Confluence page tree with the `/children` endpoint, but whiteboards and folders never show up. Why?**

That endpoint returns child pages only, and it is also deprecated. The `confluence-api` skill reference in Anthropic's `claude-tag-plugins` repository marks `GET /api/v2/pages/{id}/children` as deprecated in the Confluence Cloud v2 API and says to use `/direct-children` in its place:

```
GET /api/v2/pages/{id}/direct-children
```

The replacement returns direct children of any type, including pages, whiteboards, databases and folders. Both endpoints take the same three parameters, `cursor`, `limit` and `sort`. After switching, expect your results to contain items that are not pages.